**Questions and answers: starting a Claude customer support agent in Python**

*What does Anthropic's customer support agent guide for Claude Platform produce?*
The result is a support chatbot powered by Claude with three abilities. It answers product questions, it keeps the conversation on topic, and it generates quotes through tool use, meaning that Claude requests a call to an outside API and works the response into its reply.

*What must be on my machine first?*
You need Python 3.10 or later and a Claude API key. The key goes in an environment variable named `ANTHROPIC_API_KEY`. One command installs the three required packages:

```bash
pip install anthropic streamlit python-dotenv
```

*How can I tell whether my support operation should use an LLM at all?*
Look for five signs. Customers send a high volume of repetitive queries. Answers call for quick information synthesis. Support has to be available 24/7. Capacity must scale rapidly during peak periods. The brand needs a consistent voice. These indicators point toward automating portions of the support process with an LLM such as Claude.

*My customers write in many languages. Do I build one bot for each?*
No. Claude can hold conversations in over 200 languages, so supporting another language does not call for a separate chatbot or an extensive translation process. A need for scalable multilingual support is one of the considerations for choosing Claude over other LLMs.

*Will Python 3.9 work for following the guide?*
It falls below the stated prerequisite, which is Python 3.10 or later.